**What is the "tool runner" in Anthropic's SDKs, and what would be left for me to write?**

The tool runner is an SDK abstraction, reached through the client's beta namespace, that drives the Claude API agentic loop. It calls the API, checks `stop_reason`, runs the requested tools, appends the results and repeats. Three jobs remain yours: define each tool as a function, pass the list to the runner, and retrieve the final message. In Python:

```python
import json

import anthropic
from anthropic import beta_tool

client = anthropic.Anthropic()


@beta_tool
def list_calendar_events(date: str) -> str:
    """List all calendar events on a given date."""
    return json.dumps({"events": []})


final_message = client.beta.messages.tool_runner(
    model="claude-opus-5-6",
    max_tokens=1024,
    tools=[list_calendar_events],
    messages=[{"role": "user", "content": "What's on March 30, 2026?"}],
).until_done()
```

`until_done()` gives you the final message once the loop completes.